Step 5 of the `tres-erp-rule-suggestions` skill (TRES Finance plugin for Claude Code) is where Claude designs ERP rules, and it starts only after the architecture has been agreed with the user. The rule set is proposed as a table with four columns:

| # | Rule Name | Conditions | Accounts |
|---|---|---|---|
| 1 | ETH Inventory | asset_class=Ether | inventory_account=... |

Step 6, "Get Approval", follows: Claude presents the final rule table and iterates on it with the user until it is approved.